**Allow Auto mode** (`autoModeEnabled`) is the Claude Desktop on 3P setting to turn off if Microsoft Foundry doesn't review actions for a model that users need by the time the built-in safety check ends on February 16, 2027. Turning it off removes Auto mode from both the Claude tab and the Code tab. The change reaches each user once that user quits and reopens Claude Desktop.